**Q: I'm new to sales, and one of my contacts just opened a support ticket. How does the Common Room plugin for Claude suggest I read that?**

The Common Room plugin's contact-research skill has a reference file, the Contact Signals Interpretation Guide, that lists an opened support ticket among its activity signals. It interprets the ticket as a sign that your contact is experiencing friction, and it calls the moment an "empathy opportunity." That reading differs from the one it gives a community post or reply, which it takes to mean that the person has a question, problem or idea and is highly engaged. With a ticket, the interpretation centers on the trouble the contact is having.